How much does a cached prompt cost, and how large is the discount for batch requests? On Claude Sonnet 5.5, a cache read costs $0.10 per million tokens and the Batch API takes 50% off input and output. Cache-read prices vary by model, so a developer comparing several Claude models needs the whole list. Claude Platform keeps it, caching rates and batch discounts included, on the Pricing page: https://platform.claude.com/docs/en/about-claude/pricing.